An application that needs to create subagents dynamically, without depending on definitions stored on the filesystem, can write them inline in its Python code. The Claude Agent SDK for Python gained this ability in version 0.1.0, where it was listed as a new feature under the name programmatic subagents. The inline definitions are supplied through the option called `agents`.